**Reviewing the `cma-sandboxes` Helm chart for Claude Managed Agents. What isolates the pods, and do they each get the environment key?**

They don't get the key. In the `cma-sandboxes` chart, which runs one Claude Managed Agents (beta) sandbox per session on your Kubernetes cluster, only the dispatcher holds the environment key. The dispatcher is the component that polls the environment's work queue and gives each session its pod.

For isolation, every sandbox pod runs under gVisor and sits behind the chart's network policies. Each pod also has its own filesystem and its own resource limits. The cluster has to supply the underlying pieces: nodes that run gVisor, and a network plugin that enforces NetworkPolicy.